Data held in a tracker, budget or model built as a Claude Sheets spreadsheet became readable by another Claude-named offering. Anthropic announced the new read capability in the same changelog entry that declared Claude Sheets generally available and rolling out on all plans, including Free. The offering that gained the ability to read this spreadsheet data is Claude Data.